**Q: Can Claude actually show me how a pile of papers relate to each other, or will it only summarize them one by one?**

Claude can map the whole set. In the middle of a conversation, it reads your stack of papers and draws the argument structure of the literature inline. The map has three parts. Clusters group the papers by the claim they make. Tension lines connect the camps that disagree. A panel for each cluster says what that camp is missing. You attach the papers or your notes, ask who agrees with whom and where the disagreements are, and the map appears as you work through the set. It is one reading of the debate, so test it against your own sense of where the papers sit.